**For 40 replayed Claude API requests the body reports a dropped thinking block, but only some carry the diagnosis header. Were the rest false alarms?**

No, count all 40 as real drops. With preserved thinking, the Claude API checks each replayed `thinking` block against the conversation before it, and the contractual record of a drop is `input_transformations` in the response body. The diagnosis header is unpublished and arrives on a best-effort basis, so it can be missing from a response that lost a block. Build your count from the body and treat the header as a bonus when it appears. One precondition applies: `input_transformations` is only returned when the request carries the `thinking-binding-controls-2026-08-01` beta. Without that beta, drops are silent.